**Q: I've got a spare nRF52 board. To hook it up to the Claude desktop app, I have to port the firmware from anthropics/claude-desktop-buddy, right?**

No. You don't need any code from that GitHub repository. Its REFERENCE.md file documents the Hardware Buddy BLE Protocol, the wire protocol that the Claude desktop apps speak over Bluetooth Low Energy (BLE), and you can implement it from scratch. A device has to do two things: advertise the Nordic UART Service, the de-facto standard for serial over BLE, and parse newline-delimited JSON. Any device that can do both will work. Your nRF52 is one of the named examples, along with an Arduino, an ESP32, and a Raspberry Pi with a BLE dongle.